**Three independent queries, one script. Will they run concurrently, and what mechanism makes that possible?**

They can. In the Claude API's programmatic tool calling, any tool that allows a code execution caller (through `"allowed_callers": ["code_execution_20260120"]`) is presented to Claude's code as an async Python function. The code awaits these functions with top-level `await`, and `asyncio.gather` lets it run several at once:

```python
results = await asyncio.gather(
    query_database({"sql": "<sql>"}),
    query_database({"sql": "<sql>"}),
    query_database({"sql": "<sql>"}),
)
```

Each function takes one dict of arguments and returns the text of the `tool_result` you send back. The request needs the code execution tool at version `code_execution_20260120` or later.